# Decision guide: which Claude for Legal plugin fits transactional and advisory work?

The repository anthropics/claude-for-legal lists eight plugins under "Transactional & advisory". Match the work to the plugin.

**Vendor agreements, NDAs or SaaS subscriptions:** choose `commercial-legal`. It reviews them against your playbook, traces amendments, keeps a renewal register with cancel-by alerts, routes escalations and writes stakeholder summaries.

**Deals and entity upkeep:** choose `corporate-legal` for M&A diligence with tabular review and citation-per-cell, disclosure schedules, closing checklists, written consents, board minutes, an entity compliance tracker and post-close integration.

**Privacy questions:** `privacy-legal` triages between a PIA (privacy impact assessment), a DPIA (data protection impact assessment) and proceeding. It also generates PIAs, reviews DPAs as controller or processor, responds to DSARs (data subject access requests) and monitors drift between policy and practice.

**Product launches:** `product-legal` reviews launches against house risk calibration, checks marketing claims, assesses feature risk and runs "Is this a problem?" triage on Slack questions.

**Workforce matters:** `employment-legal` covers hire and termination review with jurisdiction-specific flags, worker classification, a leave tracker (FMLA/CFRA/PFL/ADA), internal investigations and policy drafting with state supplements.

**AI adoption:** `ai-governance-legal` triages use cases against your registry, prepares impact assessments across regimes in scope, reviews vendor AI and analyzes reg-to-policy gaps.

**Changing rules:** `regulatory-legal` supplies a regulatory feed watcher, policy diff, gaps tracker and NPRM (notice of proposed rulemaking) comment-period tracker.

**Intellectual property:** `ip-legal` handles trademark clearance, FTO (freedom-to-operate) triage, C&D (cease-and-desist) drafting and triage, DMCA takedown and counter-notice, OSS compliance, IP clause review and portfolio tracking.

All outputs are drafts for attorney review.